Yuki handles accounts payable at a marketing agency that Anthropic already invoices for Claude. A developer plans to move the agency's requests behind a third-party routing product, and Yuki wants to know who will send the bill for Claude afterward. She would prefer that it keep coming from Anthropic.

Ramp Router, an AI router in the Claude Marketplace, offers this through linked billing, a feature that is in beta. The condition is that Anthropic bills the customer's Claude Platform organization directly. A customer who meets it can link that organization in Ramp Router, and Anthropic then bills the customer for the Claude usage there. Since Anthropic invoices the agency's organization directly, the agency qualifies. Yuki asks the developer to link the organization in Ramp Router, and she notes the feature's beta status in her records.